**Porting Anthropic's ticket routing sample from Python to Go, while a colleague handles PHP. What are the prompt variable and the expected-label variable called in each language?**

Anthropic's ticket routing examples name these two variables differently across three language groups.

| Language | Prompt sent to Claude | Known label from the test case |
|---|---|---|
| Python | `classification_prompt` | `actual_intent` |
| TypeScript, C#, Go, Java | `classificationPrompt` | `actualIntent` |
| PHP | `$classificationPrompt` | `$actualIntent` |

Your Go port would use `classificationPrompt` and `actualIntent`, and your colleague's PHP port would use `$classificationPrompt` and `$actualIntent`. The roles stay the same everywhere. The prompt variable holds the classification instructions and ticket text that go to the Claude API. The label variable belongs to the evaluation function, which compares it with the intent, or category, that Claude predicted.